**Q: I'm new to the MCP Inspector. Where does it keep the list of servers I work with, and can I move it?**

That list is the catalog, the Inspector's own writable server list, intended for your working set of servers. By default it lives at `~/.mcp-inspector/mcp.json`, or at the path in the `MCP_CATALOG_PATH` environment variable. To point at a specific file, pass `--catalog <path>`:

```bash
mcp-inspector --catalog ./my-servers.json
```

The file doesn't have to exist beforehand. If it is missing, the Inspector creates it and seeds it with initial contents. A catalog can be edited in the web UI, and the Inspector writes to it, so use it for a file you are happy to have changed.